Claude's MCP client supports a specific set of authentication types, so a flow that complies with the MCP spec does not necessarily work with it. The auth reference of Anthropic's `build-mcp-server` skill lists five types: `oauth_dcr`, `oauth_cimd`, `oauth_anthropic_creds`, `custom_connection` and `none`, which means authless. Two approaches are marked as not supported: bearer tokens pasted in by the user (`static_bearer`) and a pure machine-to-machine `client_credentials` grant without user consent. The full reference is at https://claude.com/docs/connectors/building/authentication.